**Q: Our dispute involves both a copied logo and copied website text. I assume the ip-legal infringement-triage skill rolls those into one combined analysis?**

No, it keeps them apart. The infringement-triage skill in Anthropic's claude-for-legal repository tells Claude to ask which right is at issue, with the options being trademark, copyright, patent, trade secret or mixed. For a mixed matter the instruction is to "run each separately; do not blend." If your logo raises a trademark question and the text raises a copyright question, each right gets its own run.

After the right is identified, Claude is told to run a common intake on four points: party posture (whether you are the senior party or the accused one), jurisdiction, timing and exhibits.